**Collecting IDs for several workspaces in the Claude Console**

An administrator allowing two Claude workspaces to use an AWS KMS customer-managed encryption key (CMEK) needs an identifier from each of them for the key policy. Both come from the same Claude Console screen, the Data retention page (https://platform.claude.com/data-controls/retention). Pick the first workspace in the dropdown menu at the top, look under **Encryption key**, copy the value, and then repeat with the second workspace. The label on the value is **Compartment ID**.